**Non-promptable product, but we deploy through a cloud platform and might add ZDR. Where do I find out who must be eligible?**

For a non-promptable offering (one that reliably limits what your customers can tell Claude, what they get back, or both), the answer depends on what you offer and where, so look in two places:

- **Enterprise Frontier Safeguards (EFS) on a cloud platform, Claude Platform on AWS included:** begin with the requirements for each kind of offering.
- **Zero data retention (ZDR):** ask your Anthropic account team how the eligibility check applies.

The rule that lets you serve all of a non-promptable offering's customers, with only those who store their own safety data and review their own Safety Cases needing eligibility, is stated for EFS on Claude Platform itself.